Your company needs a way to represent a customer inside its own Claude organization (its organization account with Anthropic) when it uses Claude Platform OAuth, a beta service. The record that does this, standing for one customer, is the user profile. A `user_profile_id` that isn't an active user profile in your organization is a cause of the `invalid_request` error at `auth.claude.com`.